**Testing `shopt` and glob semantics in the right shell**

Bash-only behaviour, including `shopt` and the way globs match filenames, has to be tested by bash itself. Wrapping the test in a `bash <<'EOF' … EOF` heredoc achieves that, whereas an inline command does not, because the Bash tool actually runs zsh. The mismatch matters for scripts whose shebang line is `#!/usr/bin/env bash`, as it is for those in Anthropic's claude-for-msft-365-install plugin. The plugin's `verify` skill lists this among its gotchas.